A developer connects a bookkeeping agent on Claude Managed Agents to three MCP tool servers. One OAuth app has no secret, another sends its secret through HTTP Basic auth, and the third puts it in the request body. She must tell Anthropic how to authenticate when renewing each token.

In an `mcp_oauth` credential stored in a vault, Anthropic's credential store, `refresh.token_endpoint_auth` settles this. It is a discriminated union: the `type` value determines the shape.

For a public OAuth client, which has no secret:

```json
{ "type": "none" }
```

For a confidential client, which holds a secret, using HTTP Basic auth:

```json
{ "type": "client_secret_basic", "client_secret": "..." }
```

For a confidential client sending the secret in the request body:

```json
{ "type": "client_secret_post", "client_secret": "..." }
```

She picks one per credential. The `client_secret` field is write-only and never returned in API responses.